**Group permission policies and the Salesforce beta move**

A group's permission policy can contain copies of the entries that connect Claude Desktop to Salesforce: the plugin marketplace entry and the managed MCP server entry. When an organization moves off Salesforce's beta, whose server URL ends in `headless-360`, those copies must change too. They take the same current values as the main entries, such as ref `claude-prod-ga`, the name `salesforce`, the URL `https://api.salesforce.com/platform/mcp/v1/platform/headless` for a production org, and the new Consumer Key as client ID.